**Cutting cost in a computer use loop on the 4.6 models**

A developer trimming spend on a desktop automation loop might reach first for switching thinking off. On Claude Sonnet 4.6 and Claude Opus 4.6 with the `computer_20251124` tool, which needs a beta header, internal benchmarking suggests otherwise: `low` ends up using fewer output tokens than no thinking at all, as reduced mistakes mean reduced retries. At the opposite end, `max` costs extra tokens without better accuracy on UI tasks and should be avoided. The best accuracy-to-cost ratio, and the suggested default, is `medium`. All three are values of `effort`.